A script that keeps a record of token consumption per call can get exact figures from the Claude API response itself. With the Anthropic TypeScript SDK, it sends the request as usual and then reads one property of the returned message:

```typescript
const client = new Anthropic();

const message = await client.messages.create({
  max_tokens: 1024,
  messages: [{ role: "user", content: "Hello, Claude" }],
  model: "claude-opus-5-6"
});
console.log(message.usage);
```

The output looks like `{ input_tokens: 25, output_tokens: 13 }`. The property that carries these counts is `usage`.